**We already uploaded our scanned manuals with the Files API. When we move to Bedrock's InvokeModel, can requests keep pointing at those files?**

No. Amazon Bedrock's `bedrock-runtime` endpoint (the `InvokeModel` and `Converse` APIs) does not support the Files API as an input source for Claude. Hosting the manuals and linking to them doesn't help either, because URL sources for images and documents are also unsupported on this endpoint. The limit concerns these two input sources, not the PDF format: PDF support is available on Bedrock through both the Converse API and the InvokeModel API. Rework any request that references an uploaded file or a URL before you migrate it.